An intern has finished the code that pushes video into a meeting from a Windows app, and her mentor now assigns her the audio and the screen share. She worries that each will demand a completely new design.

The design carries over. The send-raw-data example in the Zoom plugin for Claude (GitHub repository anthropics/knowledge-work-plugins) states that the three raw-data send interfaces of the Zoom Meeting SDK for Windows share one pattern. Those interfaces are `IZoomSDKVideoSource` (virtual camera), `IZoomSDKVirtualAudioMicEvent` (virtual microphone) and `IZoomSDKShareSource` (virtual share source). The steps are:

1. Implement the interface.
2. Pass it during meeting join or start.
3. The SDK calls your callbacks when it is ready to send.

A callback is a method she writes and the SDK invokes. For video the ready signal is `onStartSend`, for audio `onMicStartSend`, and for sharing `onShareSendStarted`.